An office manager at a dental practice has never written an offer letter and wants to know what goes where. The offer letter template in the job-post-builder skill of Anthropic's Small Business plugin gives a fixed order to follow.

It opens with the company letterhead or logo, the date, the candidate's name and address, and a greeting by first name. Six headed sections come next: Position Details, Compensation, Benefits, Conditions of Employment, Employment At-Will and Acceptance. Some are conditional: Benefits is deleted when the employer has named no benefits program, and Employment At-Will is included or deleted depending on jurisdiction and employment type. The hiring manager then signs off with name, title, company name and date. Last comes a block in which the candidate accepts the offer, with lines for signature, date and printed name. The template requires review by qualified legal counsel before use.